# Wrong and Right: Payloads for Zoom Team Chat

The Team Chat troubleshooting guide in the Zoom plugin for Claude, part of Anthropic's knowledge-work-plugins repository, traces several failures to what a bot's server sends to Zoom. Each pair below sets a failing form beside a working one.

**Reply to webhook URL validation.** Validation fails on an incorrect response format. A generic success flag is rejected; the endpoint has to return the plain token together with its encrypted counterpart, an HMAC-SHA256 hash.

```javascript
// Wrong
{ "success": true }

// Right
{
  "plainToken": "xyz123",
  "encryptedToken": "hmac_sha256_hash"
}
```

**Chatbot message text.** A top-level `text` field is not a valid message. The guide wraps the text in an element of type `message`, inside a `body` array, inside `content`.

```javascript
// Wrong
{ "text": "Hello" }

// Right
{ "content": { "body": [ { "type": "message", "text": "Hello" } ] } }
```

**Buttons.** An item in an `actions` block needs two fields, `text` and `value`. Without `value`, the button cannot be clicked.

```javascript
// Wrong
{ "type": "actions", "items": [ { "text": "Click Me" } ] }

// Right
{ "type": "actions", "items": [ { "text": "Click Me", "value": "clicked" } ] }
```

**Raw versus sanitized text.** This case differs from the other three, since the structure can be correct while the text itself is the problem. According to the guide, messages come out truncated or garbled when they contain special characters or run beyond 4096 characters. Its remedy calls `.trim()`, strips control characters with `.replace(/[\x00-\x1F\x7F]/g, '')`, and enforces the limit with `.substring(0, 4096)`.